`CLAUDE_CODE_ENABLE_TELEMETRY`, set to `"0"` in the `env` object of the JSON on the Enterprise Admin Console's **Claude Code** page, excludes Claude Code terminals from the organization's OpenTelemetry export. It matters when **OTLP endpoint** is filled in, since signed-in terminals otherwise send data to that collector. The setting also stops export to a collector that the computer's managed settings name.

```json
{
  "env": {"CLAUDE_CODE_ENABLE_TELEMETRY": "0"}
}
```